To trim spending, a developer of an inventory app plans to turn every code-review agent down to its cheapest setting in one change. The setting is effort, and lowering it costs different models very different amounts of quality.

Anthropic's internal defect-search benchmark on Claude Managed Agents makes this visible. Claude Opus 5.5 alone dropped from a mean F1 of 0.827 at `medium` to 0.489 at `low`, while cost per run fell from $200 to $38. Its step from `high` to `medium` was gentle: 2.3 points lower for 15% less. Claude Fable 5.2 alone, measured before its release, lost only 4.3 points going all the way from `high` to `low`, for 37% less.

The developer should test each effort step per model on the app's own tasks. On this benchmark, `medium` was a modest compromise for Opus 5.5, and `low` was a steep drop.